A mentor for new teachers is reviewing two things that a first-year teacher made with AI help: a chat in which she worked through tomorrow's lesson, and a short math quiz. The mentor wants a rubric for each. The `evals` directory of the GitHub repository anthropics/k12-teacher-skills has one for both.

For the chat, `k12-lesson-prep/rubrics/` holds `internalization.csv`, which scores the prep conversation and the teacher-only prep note. These are the outputs of the `k12-lesson-prep` skill, a prep partner for a lesson the teacher already has.

For the quiz, `k12-check-for-understanding/rubrics/` holds `math.csv`, which scores item quality, misconception-based distractors (wrong answer choices drawn from documented misconceptions) and the teacher guide. The matching skill, `k12-check-for-understanding`, builds a 1–3 item formative check for a math standard.